**Picking up MCP server state after a restart or on another device**

A user restarts the app, reloads the page, or switches devices and reopens a saved conversation. The identifier for the server-side state is already there, because it arrived in a tool result and was stored with the rest of the transcript. Provided the client persists its chats, nothing extra has to be built for this to work. The identifiers that behave this way are the explicit state handles described in SEP-2567, the Model Context Protocol proposal created 2026-03-11.